# Planning notes: the life of a self-hosted environment in Managed Agents

These notes follow one self-hosted environment in Claude Managed Agents (beta) from definition to removal, using the Python SDK's names.

**Defining it.** The environment and the agent used with it are written as files, committed to version control and synced with the Anthropic CLI command `ant apply`, the approach advised for most users. The CLI calls the same REST API that the SDK methods, such as `client.beta.environments.create`, call.

**Operating it.** Self-hosting brings in a resource named Environment Work. It is not at the top of the `beta` namespace, so look for it one level down:

```python
client.beta.environments.work.poller
client.beta.environments.work.stats
client.beta.environments.work.stop
```

TypeScript uses the same path and method names.

**Headers along the way.** Environment, agent, session, vault, deployment and deployment run calls use `anthropic-beta: managed-agents-2026-04-01`, which the SDK attaches. If the project adds a memory store, those calls switch to `agent-memory-2026-07-22`. Calls to the Files or Skills APIs need no beta header, as both are out of beta.

**Retiring it.** The environment has both `delete` and `archive`, and so do sessions, vaults, credentials and memory stores. The neighbouring resources offer less choice. Agents, session threads and deployments list `archive` alone. Session resources and individual memories list `delete` alone, and memory versions have only `redact`. Decide about the agent separately from the environment: archiving an agent cannot be undone, it makes the agent read-only, and it stops new sessions from referencing it.